**Which `tool_choice` values work with manual extended thinking?**

Only two work on the Claude API: `tool_choice: {"type": "auto"}`, which is the default, and `tool_choice: {"type": "none"}`. Manual extended thinking is the legacy mode that you request with `thinking: {"type": "enabled"}` and a `budget_tokens` value, and it gives you no way to force a tool call.

The mode exists only on older models. Claude Haiku 4.5, for example, has manual extended thinking only, while Claude Sonnet 4.6 and Claude Opus 4.6 offer both manual and adaptive thinking. On Claude 4.7 and later models, `type: enabled` returns a 400 error. If you need forced tool use with `thinking` set, adaptive thinking (`{"type": "adaptive"}`) accepts it, except on the models listed under "Forcing tool use" in Anthropic's documentation.